Beta status applies to one of Anthropic's eight Claude API client SDKs, the one offering an async client with typed errors and typed requests. That is the Rust SDK, the `anthropic` crate on crates.io, at `0.5.0`. Streaming helpers and Sorbet types, by contrast, point to the Ruby SDK, which RubyGems hosts as `anthropic` and whose newest release is `2.25.0`.